A reviewer spots two constants in a library-catalog blurb service: one hour and 365 days. After every renewal, the code adds them to the current time to compute when a library's Claude credentials will run out.

Both calculations can be wrong under Claude Platform OAuth (beta). A `refresh_token` lasts up to 1 year counted from the authorization code exchange, the moment the app traded its code for tokens, and a refresh doesn't extend that. Restarting a 365-day clock at each renewal overstates the time left. An `access_token` lasts up to 1 hour, which is a ceiling. The fix is to drop the constants and read the token response: `expires_in` gives the seconds left on the access token, and `refresh_token_expires_in` gives them for the refresh token. Where a response includes either value, it takes precedence over the published lifetimes.